# Troubleshooting: Security posture API counts disagree with the page

**Symptom.** Numbers computed from the Compliance API's Security posture results endpoint (`GET /v1/compliance/organizations/{organization_id}/security_posture`) differ from the summary line on the Security posture page.

**First, confirm the counting rule.** The response supplies no score or counts, so the arithmetic is yours. The page's passed figure corresponds to entries whose `rating` is `passed`. Its total corresponds to entries rated `passed`, `failed`, or `not_attested`, minus those with the `status` `attestation_not_enabled`. Entries rated `descriptive` go into neither. If your script follows this rule, check the cases below.

**Both numbers are lower than the page's.** The page counts some controls that the response leaves out, and the response does not name them. You can diff the `id` values against earlier responses for the same organization, which reveals a control that was listed once and is now missing. A control that has never appeared in any response cannot be found this way. An omitted control must not be added to the Passed figure.

**Failed is higher and passed is lower.** An attestation is a recorded statement about a control, with a value such as Completed, Accepted risk, or Failed. When an automatic control fails its check and a Completed attestation is in effect, the page displays Passed while the API rates it `failed`. The `failed` rating also covers controls attested as Failed (`control_failed`), so it does not always mean that an automatic check failed.

**The gap changes between comparisons.** Every API request evaluates all controls afresh, and every page load does the same. A setting may change between the two evaluations, or it may be readable during one and unreadable during the other.